Claude for Financial Services, Anthropic's package for financial firms, connects to pre-built data sources. They include LSEG, FactSet, S&P Global (Capital IQ), Morningstar, PitchBook, Moody's, Dun & Bradstreet, Daloopa, Box, Databricks, and Snowflake. A firm can connect its own internal data as well. Anthropic says that Claude cites its sources so teams can check the work.